Seat maps on a concert ticketing site show the wrong prices, and nobody knows whether the bug is in the web interface or the server. Those are separate GitHub projects. The developer's plan was to run the agent twice and paste findings from one run into the other.

A single Claude Managed Agents session can hold both. Repositories are mounted as session resources, and the `resources` array accepts several `github_repository` entries. Each has its own `url`, `mount_path` and `authorization_token`. In the Ruby SDK:

```ruby
resources = [
  {
    type: "github_repository",
    url: "https://github.com/org/frontend",
    mount_path: "/workspace/frontend",
    authorization_token: "ghp_your_github_token"
  },
  {
    type: "github_repository",
    url: "https://github.com/org/backend",
    mount_path: "/workspace/backend",
    authorization_token: "ghp_your_github_token"
  }
]

session = client.beta.sessions.create(
  agent: agent.id,
  environment_id: environment.id,
  async_tools: {type: "enabled"},
  resources: resources
)
```

After this beta call, one project is at `/workspace/frontend` and the other at `/workspace/backend`.